**Brand-new Claude Enterprise org. Is Unified Claude on or off out of the box?**

On. New Claude Enterprise organizations have Unified Claude enabled by default, according to Anthropic's changelog entry announcing its general availability. Unified Claude is one experience for chat and Cowork, in which members start a task without picking between the two. The setting appears on the Capabilities page of Organization settings. Existing organizations were given a different schedule: Anthropic said they would get it on by default on November 16 unless an admin opts out for now with "Keep disabled". Organizations with zero data retention for Claude Code, HIPAA, or customer-managed keys stay on their current setup.